**How does Claude Code know how to fix my Agent Battle setup when it breaks? And where do those slash commands come from?**

Both come from files in the `agent-battle/` directory of Anthropic's `anthropics/cwc-workshops` repository. `CLAUDE.md` is a troubleshooting playbook, and Claude Code reads it. The `.claude/commands/` directory defines the two commands you type at the Claude Code prompt, `/cwc-setup` and `/cwc-fix`. The first installs dependencies, starts the local Minecraft server and bot, connects the bot to the event relay and ends with `▸ ready`. The second is for when anything breaks. The workshop also offers a blunter alternative to `/cwc-fix`:

```bash
./setup.sh --restart && rm -f .agent_cache.json
```